**Claude Console controls under Linked billing**

Linked billing, launched in beta on November 17, 2026, let customers pay for the Claude usage in a developer's app through their own Claude organization. It gave those customers two controls in the Claude Console. One was a spend cap for the app, and the other was the ability to unlink the app. Linked billing worked for customers whose organization pays Anthropic directly for API usage.